The lone security engineer at a growing startup needs a concrete plan for checking the company's own code with a model. Anthropic's guide "Using LLMs to secure source code" (May 27, 2026), written for Claude Opus users, lays out the sequence. He picks one service or package. He bootstraps a threat model, which decides what counts as a vulnerability, from the code and docs, and goes through the interview. He invests in a sandbox of his environment, an isolated place for running agents and proving exploits. Then he scans, has an independent agent verify the findings, and triages them by his own criteria, reviewing everything rated high and above. He patches what needs fixing and re-scans periodically.